**Q: Our self-hosted runners reach the Anthropic API through `HTTPS_PROXY`, and we have `CLAUDE_CODE_DISABLE_EXPERIMENTAL_BETAS=1` set. My plan is to add `CLAUDE_CODE_AUTO_MODE_SERVER=1` and call it done. Good?**

That won't work for your setup. When sessions on a Claude Code self-hosted runner call the Anthropic API directly or through `HTTPS_PROXY`, `CLAUDE_CODE_AUTO_MODE_SERVER=1` doesn't override `CLAUDE_CODE_DISABLE_EXPERIMENTAL_BETAS`, which turns auto mode's server-side checks off.

Instead, get your proxy to accept beta features, then remove `CLAUDE_CODE_DISABLE_EXPERIMENTAL_BETAS`. Keeping the variable and adding the override is the route for a gateway or cloud provider that needs it. Auto mode's checks are moving from Claude Code to the server, and runners should be updated before February 16, 2027. Self-hosted environments are in public beta on Team and Enterprise plans.